Slow answers from a support chatbot running on Claude Opus 5.6 have a two-step remedy. Begin by reducing the effort level while keeping the same model. Sometimes that is not enough, because long prompts, tool use or retrieval-augmented generation (RAG) continue to drag out response time. In that case a switch of model is worth testing, and the one to test is Claude Haiku 5.5.